A product designer pastes a claude.ai artifact link into Claude Code and asks Claude to read it. In one session no question appears. In another she is asked before the read. She wants to know what decides it.

The deciding factor is the session's network access. Claude Code 2.1.286 improved claude.ai artifact link reads so that the WebFetch tool asks the same questions as the Artifact tool's read. While the session's network access is on, there is no artifact prompt. While it is off, there is one prompt per artifact, so three different artifacts mean three prompts.

The release also tightened who can approve. A yes given by auto mode no longer counts where only the user can answer. In those cases the designer has to give the answer herself, even if the session is in auto mode.